**Telling cloud providers apart in Claude Code spans**

An organization that runs Claude Code through both Amazon Bedrock and Google Cloud's Agent Platform cannot split its beta traces by `gen_ai.system`, since that `claude_code.llm_request` attribute is fixed at `anthropic`. Another attribute does distinguish them. It reports `gcp.vertex_ai` for Agent Platform, `aws.bedrock` for Bedrock including its Mantle endpoint, and `anthropic` otherwise. Spans include it on Claude Code v2.1.300 or later under the name `gen_ai.provider.name`.